Noor rotated an encryption passphrase on Friday. On Monday her server-testing tool shows no saved credentials, and it will not write new ones over the old file. She fears that the data was wiped.

The file is still there. When the passphrase for the encrypted secrets file of the MCP Inspector (v2) changes or is lost, the existing file can no longer be decrypted. The Inspector then reads it as empty and refuses to overwrite it, a failure that is deliberately loud.

Noor has two ways forward. If she still has the old passphrase, she can restore it so that the file can be decrypted again. If it is gone, or she wants to keep the new one, she deletes the secrets file (`~/.mcp-inspector/secrets.json` on a host without a keychain) and re-enters the values.